Tools for payments, transfers, card details and fraud verdicts exist in the Orla bookkeeping service, but by Orla's account they sit behind a separate door and have a human signature in front of them. None of the four is offered at the address that Claude connects to. Leaving them off that address, rather than refusing requests for them, is why the Orla connector for Claude has no ability to move money.